**As a Claude Tag admin: is there any guard against misclicking Disconnect on our GitHub installation? And must scheduled routines always start a new Slack message?**

The Claude Code 2.1.269 release changed both points for Claude Tag. In admin settings, a confirmation dialog was added before Connect all or Disconnect on a GitHub installation. Its purpose is to guard against accidental organization-wide changes.

Scheduled routines in Slack channels were also improved. A routine run can now reply in an existing thread, where previously it always posted a new top-level channel message. A fresh top-level post is therefore no longer the only place a run's output can go.